**Decision guide: `ant` CLI, curl or Python for a scheduled membership export**

An administrator who wants a nightly list of organization members from the Claude Admin API (the endpoints under `/v1/organizations/*` that manage the organization itself) has three lightweight options. The number 10 means something different in each.

**Choose the `ant` CLI when a bounded sample is enough.** In `ant beta:organization:users list --limit 10`, the `--limit` flag caps the results, so at most ten members come back. The same holds for the invite, workspace, workspace-member and API-key lists. Most other `ant` list commands work differently: there `--limit` sets the page size and `--max-items` is the cap. A flag copied from such a command into a member export can shorten the export.

**Choose curl or raw HTTP when no SDK is available.** A request such as `GET /v1/organizations/users?limit=10` returns one page. The script has to fetch each further page itself through cursor pagination, one request per page.

**Choose the Python SDK when the export must be complete with little code.** SDK releases from August 26, 2026 on expose the Admin API under `client.beta.organization`:

```python
for user in client.beta.organization.users.list(limit=10):
    print(f"{user.id}: {user.email} ({user.role})")
```

The call returns an iterator that fetches more pages automatically. Here `limit=10` is the page size and not the total, so an organization with 45 members prints 45 lines.

If the nightly job also records rate limits, the same planning applies. The lists `rate_limits` and `workspaces.rate_limits` support pagination, and the job should page them like the other list endpoints instead of treating the first response as the whole report.